A developer of a warehouse robotics scheduler wants an agent that inspects code for deadlocks and reports them without touching any file. So far he has relied on a line in the prompt saying "don't edit anything". In a Claude Managed Agents (beta) multiagent session, all agents share the container's filesystem, but each has its own tools, so the reviewer can be made read-only through its toolset. Use an allow-list: switch everything in `agent_toolset_20260401` off by default, then enable only the reading tools. This goes in the Python `client.beta.agents.create` call for the reviewer:

```python
tools=[{"type": "agent_toolset_20260401",
        "default_config": {"enabled": False, "permission_policy": {"type": "auto"}},
        "configs": [{"name": n, "enabled": True} for n in ("read", "glob", "grep")]}]
```

`default_config` sets the baseline to disabled, and `configs` turns on `read`, `glob` and `grep` by name. Every other tool in the toolset stays off.